Inspection reports arrive at a building-maintenance service as streams of bytes inside its Go backend. The developer wants to hand each one to Claude labelled with its name and marked as a PDF, and was about to assemble the multipart form by hand.

The Claude API Go SDK already covers this for the Files API, Claude Platform's file upload feature. The `File` field of `anthropic.FileUploadParams` accepts an `io.Reader`, so the stream can be passed in. Wrapping it with `anthropic.File(reader, filename, contentType)` attaches the filename and content type used in the multipart encoding.

```go
// body is an io.Reader holding the report
meta, err := client.Files.Upload(ctx, anthropic.FileUploadParams{
    File: anthropic.File(body, "boiler_inspection.pdf", "application/pdf"),
})
```

Because the Files API is out of beta, `client.Files` is used without a beta header; this requires Go SDK 1.65.0 or later.